# Troubleshooting: error texts in Claude Desktop on 3P behind an LLM gateway

**`bound to a different conversation` in a provider `400`.** On models with preserved thinking, where thinking blocks are tied to the content before them, this means the earlier content changed. Your gateway or a Claude Desktop update are possible causes. To test the gateway, compare `system`, `tools`, and `messages` in the request it received with the request it sent upstream. Only `cache_control` markers should differ.

**A `400` saying a thinking block's signature is invalid.** Check whether someone routed a model alias to a different model. Conversations that predate the change send the previous model's thinking blocks to the new model. In versions before Claude Desktop 19.28495.1, a conversation reopened after the change omits those blocks if the gateway's responses name the model behind the alias.

**Every message in one conversation fails after a thinking-block rejection.** In Claude Desktop 18.19841.1 or later, look for a gateway that converts the rejection to a status such as `403` or `500`, or delivers it inside a stream that opened with `200`. Forward the provider's status code and body unchanged.

**An error ending in `If other sessions work and this one keeps failing, start a new session.`** In Claude Desktop 18.19841.1 or later, this can appear when the gateway refused every request for one message with a `400` or `422` containing only its own text. The gateway log can show two extra requests, the second with no `thinking` or `redacted_thinking` blocks in `messages`.

**A "Blocked by your organization’s policy" card with cut-off text.** The gateway refused the message with the `dlp_request_denied` code. The Claude and Code tabs show the gateway's message as plain text and truncate a long one, so keep it under 1,000 characters.